**Q: K8s rolling restart of our Claude Code runners. Which counter do the killed sessions land in?**

They land in `sessions_interrupted_total`. The runner of a Claude Code self-hosted environment (public beta for Team and Enterprise plans) increments that Prometheus counter when it terminates a session's child process for an operational reason that is neither a session success nor a runner fault. A drain is one such reason, and a Kubernetes rolling restart that sends `SIGTERM` is an example of a drain.

The counter also covers a session that overstays its lifetime limit. If a session is still on the runner when the `SELF_HOSTED_RUNNER_MAX_LIFETIME_GRACE_MS` grace window after its `--kill-session-after-min` limit ends, the runner terminates it and counts it as interrupted. Like other `_MS` variables, that one is set in milliseconds.